To try a plugin in Claude Code for a single session, start Claude Code with `claude --plugin-dir <path>`; the plugin is loaded for that session and no longer. Getting the same folder into claude.ai chat and Cowork from a file works differently: compress the plugin folder into a zip, then choose **Add > Upload plugin** and provide that zip.